**I was told that Bearer auth is for tokens only and that Claude Admin API keys must go in `x-api-key`. True?**

Not quite. The `Authorization` header takes both credentials that manage an organization on Claude Platform: an Admin API key, or an access token with the `org:admin` scope.

```
Authorization: Bearer <credential>
```

For an Admin API key, `x-api-key` is a second valid option, not a requirement:

```
x-api-key: <key>
```

An `org:admin` token belongs in the `Authorization` header. Code that might hold either credential can therefore use the Bearer form in both cases, and code that already sends an Admin API key in `x-api-key` can stay as it is.